**Claude Code says "the 200K limit isn't enforced". Meaning? Fix?**

The warning reads:

```text
CLAUDE_CODE_DISABLE_1M_CONTEXT is set, but the 200K limit isn't enforced for <model>, so this session can grow past it. To enforce it, set CLAUDE_CODE_AUTO_COMPACT_WINDOW=200000 (or the autoCompactWindow setting).
```

You set `CLAUDE_CODE_DISABLE_1M_CONTEXT=1` to hold sessions on 1M-context models to 200K, but no compaction threshold caps this session at or below 200K, so the conversation can outgrow that size.

The fix depends on which window you want. For the 200K cap, set `CLAUDE_CODE_AUTO_COMPACT_WINDOW=200000`, or set `autoCompactWindow` to `200000` in your settings, so auto-compaction compacts at that boundary. For the model's full window, unset `CLAUDE_CODE_DISABLE_1M_CONTEXT`. The warning reports only that the limit isn't enforced.